**Exercise: sort 27 regions into three groups**

The Messages API on Claude in Amazon Bedrock (`bedrock-mantle`) is available in 27 AWS regions. Sort them by the endpoint types they list.

Three definitions are needed. *Global* is dynamic routing over all available regions for maximum availability, at no premium. *Regional* endpoints serve data-residency requirements by resolving to the one region specified, at a 10 percent premium over global, and an inference profile (US, EU, JP, or AU) widens routing to several regions in one geography. *In-region only* means direct single-region routing that needs no profile.

**Group 1: Global alone (10 regions).** Cape Town (`af-south-1`), Tel Aviv (`il-central-1`), UAE (`me-central-1`), São Paulo (`sa-east-1`), Calgary (`ca-west-1`), Seoul, Mumbai, Hyderabad, Singapore, and Jakarta.

**Group 2: Global plus a profile (10 regions).**
- US: N. California (`us-west-1`) and Canada Central (`ca-central-1`)
- EU: Frankfurt, Zurich, Milan, Spain, London, and Paris
- JP: Osaka (`ap-northeast-3`)
- AU: Sydney (`ap-southeast-2`)

**Group 3: Global, a profile, and In-region only (7 regions).**
- US: `us-east-1`, `us-east-2`, and `us-west-2`
- EU: Stockholm (`eu-north-1`) and Ireland (`eu-west-1`)
- JP: Tokyo (`ap-northeast-1`)
- AU: Melbourne (`ap-southeast-4`)

**Check the result.** Adding groups 2 and 3 by profile gives five regions for US, eight for EU, two for JP, and two for AU. Those 17 and the 10 Global-only regions make 27. One of the five US entries is a Canadian region. Each profile has at least one member in group 3, and no region offers In-region only routing without also listing a profile.